Group priority in Claude for Government decides which directory group's Config settings a person receives. Only one group's settings ever apply to someone. For a member of several groups, the highest-priority group that has any configuration is used, and the others are ignored for that person. A group counts as having configuration for a person once any setting is set or locked for it, either as a tenant-wide group setting or as an organization group setting in that person's own organization.